A catalog-cleanup tool for an online furniture store gives uneven results: one run marks products "confirmed" that plainly have errors, and another does nothing midway. The tool uses dynamic workflows in Claude Managed Agents (beta), where the agent writes a workflow of phases for work with many pieces. The developer has asked the agent to print the workflow, a paid turn that yields the agent's own copy, and needs to know what to look for.

Three checks fit these symptoms. First, find any phase that depends on a list that can be empty. Second, trace the values each phase returns and note any that no later phase uses or checks. Third, read the prompts the workflow writes for its agents and see how they define words such as "passed" or "confirmed". A loose definition there is a candidate cause for the wrongly approved products.